**Returning Claude's earlier reasoning in a later request**

To continue a conversation with earlier reasoning included, an application can pass back to the Claude API the reasoning content that it received in a previous response. The objects that make this trip are thinking blocks, which are accompanied by summaries and signatures. For example, after Claude Opus 5.5 thinks for 3,000 tokens on one turn, those 3,000 tokens come back as input on the next turn, along with the prompt and the answer. Whether an earlier block is kept in the context depends on which Claude model is in use.